**From reactive maintenance to triggered Claude runs**

In traditional maintenance, every ticket or incident waits for a person. A 3 a.m. alert can be missed, a ticket can sit in the backlog, and post-mortem actions may never reach the codebase if another fire starts first. The alternative in Claude Academy's AI-native SDLC playbook lets a schedule, channel message, ticket or metric breaching its control band (its normal range) start Claude directly. Claude's actions are limited to gated routes, its diagnosis is recorded in an `intent.md` file, and the human job becomes triage and review. The playbook calls this approach AI-native maintenance, its Stage 6.